# Decision guide: when to use `/status-report` and what to connect

This guide covers the status-report skill of the Operations plugin in Anthropic's anthropics/knowledge-work-plugins repository.

**Does the job fit the skill?** According to its description, the skill applies when you need to do any of the following:

- Write an update for leadership on a weekly or monthly cycle.
- Rate project health as green, yellow or red.
- Bring risks and decisions to stakeholders who need to act on them.
- Convert project tracker activity into a narrative that people can read.

**Which connectors match your material?** A connector links Claude to another tool. The skill gives separate instructions for three kinds, and each set applies only when that connector is connected.

*Your facts are in a project tracker.* With a tracker connected, Claude is told to retrieve project status, completed items and upcoming milestones automatically, and to pick out at-risk items and overdue tasks.

*Decisions and blockers come up in team chat.* With chat connected, the skill has Claude scan recent team discussions for decisions and blockers worth including. It also tells Claude to offer to post the finished report to a channel, so the instruction is to offer rather than to post unprompted.

*The period was shaped by meetings.* With a calendar connected, Claude is directed to reference key meetings and decisions from the reporting period.

**What if nothing is connected?** The Operations plugin's README states that all of its commands work standalone when you provide context and details, so the report can be built from what you supply.